**`Container` and `ContainerSkill` (Claude Messages API)**

`Container` is an object in the Claude Messages API that holds information about the container used in the request. It exists for the code execution tool. `ContainerSkill` is a related object that represents a skill that was loaded in a container, and the API reference marks it as a response model.